A two-person team builds a podcast-transcript summarizer on their laptops and deploys it to Cloud Run. They want one piece of client code for both places, without branches for each environment's login.

The SDK client for Claude Models on Google Cloud (Anthropic managed), the Anthropic-run Claude API reached through a Google Cloud project, gets its access token from Application Default Credentials (ADC). Any credential source that ADC supports works. On a laptop, each developer runs:

```bash
gcloud auth application-default login
```

On Google Cloud, for example Compute Engine, GKE or Cloud Run, the client automatically uses the service account attached to the workload. With the project available and `ANTHROPIC_GOOGLE_CLOUD_WORKSPACE_ID` set, the Python code is identical in both places:

```python
from anthropic import AnthropicGoogleCloud

client = AnthropicGoogleCloud()
```